`config({ capabilities: [...] })` defines which Zoom Apps SDK APIs an app can use. Only the APIs named in the `capabilities` array are available, and calling one that is unlisted throws an error. The zoom-apps-sdk skill in the partner-built Zoom plugin notes that the same rule covers event listeners, so an event such as `onAuthorized` is listed alongside methods:

```javascript
await zoomSdk.config({
  capabilities: ['getUserContext', 'authorize', 'onAuthorized'],
  version: '0.16'
});
```